**Q: My one-click action in the Claude Agent SDK email-agent demo needs an AI-written summary, and it also has to contact an outside service. Can the handler do both?**

Yes, through two methods on the `ActionContext` object that the TypeScript handler receives as `context`. For AI, call `context.callAgent<T>()` with an options object. Only `prompt` is required; `systemPrompt`, `tools` (an array of strings) and `maxTokens` are optional. The call returns `Promise<T>`, and `T` defaults to `any`.

For external APIs, call `context.fetch(url, options?)`, where `options` is a `RequestInit`. It resolves to a `Response`.

```typescript
const summary = await context.callAgent<string>({
  prompt: "Summarize this update: " + params.text,
  maxTokens: 500
});

const response = await context.fetch(params.url);
```